To trace what Claude did to a workbook, deck, document or email through Claude for Excel, PowerPoint, Word or Outlook, look in your OpenTelemetry collector for the `INTERNAL` spans that represent tool calls, never more than one per call. They are named `agent.tool_execution`. A query should allow for more than one parent. A tool that began once the requesting model call was over hangs from `agent.query`, the root of the user turn; otherwise it hangs from that call's `agent.stream` span. Calls by PowerPoint slide workers follow a separate rule. Custom collectors need Claude Enterprise or a direct-provider deployment.